**A detail goes missing after a summary**

An agent running on `claude-opus-5-5` may need a detail from early in a long task and find that Claude no longer has it. This happens when the early messages were swapped for a summary that omitted the detail. Claude's knowledge of replaced messages is limited to the summary's contents, and it has no way to recover the rest. That is the trade-off of server-side compaction in the Claude API (beta, header `compact-2026-09-04`), so resend whatever the agent still requires.